Client-side fallback, the SDK middleware that retries a refused Claude Messages API request on fallback models you choose, is in beta on Amazon Bedrock (bedrock-runtime) for eleven models. They are Claude Fable 5.2, Mythos 5.2, Fable 5.1, Mythos 5.1, Fable 5, Opus 5.6, Opus 5.5, Opus 5, Sonnet 5.6, Sonnet 5.5, and Haiku 5.5. Claude Mythos 5 does not appear among them.